**First time in an Agent SDK workshop breakout. Where do I tell the agent how to behave, and what's the task that appears when I just hit Enter?**

Both are settings in the breakout's Python `config.py` in the Agent SDK workshop (anthropics/agent-sdk-workshop). `SYSTEM_PROMPT` holds the main agent's instructions, and it's where most of the iteration happens, so expect to edit it more than the other settings. `DEFAULT_TASK` is the task shown when you press Enter at the prompt.

Neither setting has one fixed default. The starting values of `SYSTEM_PROMPT` and `DEFAULT_TASK` vary, so check your own `config.py` to see what they currently contain before changing them.